The `/claim-chart` skill belongs to the litigation-legal plugin in Anthropic's claude-for-legal GitHub repository, and it builds element charts for patent claims or civil causes of action. Before producing a spreadsheet, it tells Claude to ask whether the team works in Excel or Google Sheets. The spreadsheet then follows the pattern of the `tabular-review` skill from the corporate-legal plugin, reusing its cell-level citation model, its state-based color coding, its `Verified` column and its schema sheet.